Priya administers a web application and has switched on one specific protection. A colleague later set a broad switch to off, and Priya now suspects her narrower setting has stopped doing anything, although no warning appeared.

The Claude Security plugin for Claude Code names this pattern in its Configuration Interaction Audit, stage 3 of the attack-surface-analysis skill. Master-switch shadowing is a broad "off" option silently neutering a narrow "on" option that the operator believes is active. How Claude treats it depends on documentation. When the master switch is documented to have that reach, the combination counts as known and is recorded as covered. When it is not documented, Claude reports it under class 2, inconsistent combinations: assignments the program accepts without error, warning or documented description although the code requires them excluded.